Output grew sixfold when Anthropic swapped a short closing format for a long one on Claude Sonnet 5 in August 2026. The short version ended each of 20 triaged issues with two lines, LABEL and SUMMARY. The long version said "Be thorough and explicit." and wanted separate headings for the problem summary, the evidence, a duplicate check, the recommended label, next steps and confidence. That second format is the memo instruction from Anthropic's answer-format measurement, where each result is the mean of three runs.